**Stand-in progress updates on early stops**

A progress update (Claude API beta) is normally a `thinking` block that introduces a tool call on supported models such as `claude-opus-5-6`. It can also close a response that stopped early. When a response stops on `max_tokens`, `model_context_window_exceeded` or `stop_sequence` shortly after a tool call or result, its last block can be an update that stands in for the unfinished work. With Resumable Messages turned on, the response has no such block.